Recommendations, a section of the memo template in the internal-investigation skill of Anthropic's employment-legal plugin (claude-for-legal repository), is organized by action type. It has five headings: disciplinary action, policy or process changes, training, further investigation and monitoring. For disciplinary action, if there is any, the template says to state the basis and not just the outcome. Further investigation covers any threads that were not fully resolved.